A support lead is writing a cheat sheet for teammates who keep asking which lookup to run for past calls. He wants one clear rule per kind of request.

The Zoom plugin's zoom-mcp skill matches four needs to tools on the Zoom MCP server:

- To search by topic or by what was discussed, call `search_meetings` and follow it with `get_meeting_assets`.
- To inspect all assets linked to a meeting, call `get_meeting_assets`.
- To list recordings by user or date, call `recordings_list`.
- To fetch recording-oriented resources for a specific meeting, call `get_recording_resource`.

The starting point decides the tool. A teammate asking "when did we talk about refunds?" begins from a topic and needs the two-step search. Someone asking for their own recordings from last week needs `recordings_list`, and someone wanting the transcript timeline of one known meeting needs `get_recording_resource`.